**Q: How do I tell from the Compliance API that somebody edited one of our environments?**

A: Look for the `environment_updated` activity, which the Claude Compliance API returns as an `EnvironmentUpdated` object from `GET /v1/compliance/activities`. You can narrow the feed to that type with the `activity_types[]` filter:

```
GET /v1/compliance/activities?activity_types[]=environment_updated
```

Each such activity carries an `actor`, an `environment_id` holding the tagged ID of the environment that was updated, and an `updates` array listing the field-level changes applied in that update. The fields `id`, `created_at`, `organization_id` and `organization_uuid` are optional, and the two organization fields can also be null, so your parser should cope when they are missing.